# How to switch skill and plugin security scanning on or off in Claude Enterprise

Skill and plugin security scanning is the Claude Enterprise feature that checks added skills and plugins for misuse of their access and blocks those that fail.

**Check whether it applies.** Scanning does not apply to organizations that use customer-managed encryption keys (CMEK), zero data retention (ZDR), or HIPAA configurations. It is on by default for Enterprise organizations that hadn't chosen a setting before October 2, 2026, so it may already be running.

**Check your permissions.** You must be an Owner or Primary Owner, or hold a custom role in which **Libraries** is set to **Can manage**.

**Change the setting.**

1. Open **Organization settings** and go to **Policy**.
2. Turn **Skill and plugin security scanning** on or off. Where **Policy** is its own page, the switch is labeled **Plugin security scanning**.

**After turning it on.** Nothing that the organization already has is scanned at that moment. Existing versions of skills and plugins continue to work until an upload, an edit, or a sync replaces them, and the replacing version is the first one to be scanned.

**After turning it off.** Members gain the use of skills and plugins that the scan had blocked. If you later turn scanning back on, Claude does not start a scan of the versions that arrived while it was off.